An admin on a Claude Team plan who is connecting Microsoft Entra ID for single sign-on can use JIT (just-in-time) provisioning and should skip the automatic provisioning setup in Entra, because Team plans do not offer it. Only Enterprise plans and eligible Console organizations can have Entra provision people into Claude that way, and they need an Entra ID P1 or P2 license for it. That restricted option is SCIM provisioning.